# Defining a subagent in Python code (Agent SDK)

Creating a subagent in code with the Python Agent SDK takes two pieces of text at minimum. One says in natural language when the agent should be used, and the other is its system prompt. They fill the `description` and `prompt` fields of the `AgentDefinition` dataclass, and nothing else is mandatory.

```python
from claude_agent_sdk import AgentDefinition, ClaudeAgentOptions

reviewer = AgentDefinition(
    description="Reviews code changes",
    prompt="You are a code reviewer. Report issues in the diff.",
)
options = ClaudeAgentOptions(agents={"code-reviewer": reviewer})
```

The key in the `agents` dict, here `"code-reviewer"`, is the subagent's name.